**Q: I manage a dev team, and my read is that Anthropic doesn't think the leading companies are winning by taking engineers out of the process. Have I got that right?**

Yes. Anthropic made that argument in its January 21, 2026 article on agentic coding trends, "Eight trends defining how software gets built in 2026." In its words: "The organizations pulling ahead aren't removing engineers from the loop, they're making engineer expertise count where it matters most." On Anthropic's account, engineers at the leading organizations stay involved while AI coding agents take on implementation work. The article named architecture, system design and strategic decisions as the places where engineers are focusing their own expertise as they move toward coordinating agents that write code.